Customers at a drive-through coffee chain speak their orders to a voice assistant, and any pause feels awkward. The developer, using Claude Haiku 5.5, never asked for the model to reason before answering, yet wants to be sure it skips that step.

On Claude Haiku 5.5, thinking is on unless it is turned off. The model supports adaptive thinking only, and adaptive thinking is the default. To switch it off, the request sets:

```json
"thinking": {"type": "disabled"}
```

One condition applies. Claude Haiku 5.5 accepts `disabled` only when `effort` is `high` or below. The `effort` parameter on this model ranges from `low` through `max` and defaults to `medium`, so a request that leaves effort alone can disable thinking. A developer who later raises effort above `high` for harder requests has to remove the `disabled` setting from those requests.